No orders placed, no funds moved and no changes made to the user's account: these are the three limits stated for a Claude marketplace connector that supplies Indonesian stock market data and reads a user's portfolio. The claim comes from the listing for Invezgo, which describes all of the connector's tools as read-only.